**I assumed Cove picked Claude on purely technical grounds like speed and context size. Did softer qualities matter at all?**

They did. Stephen Chau, co-founder of the visual AI workspace Cove, highlighted the importance of Claude's tone. In the Cove customer case study on claude.com, he said: "We think of Cove as your AI thought partner. In considering the best collaborative partnerships you've had, the tonality is a big part." His reasoning ties tone to the role Cove wants its AI to play, that of a partner working through ideas with the user. Tone sat alongside technical factors raised by co-founder Mike Chu, including Claude's large context window and prompt caching.